# Troubleshooting: a Claude request to `aiplatform.googleapis.com` written in the wrong shape

**Situation.** You copied a Claude Messages API request from the Anthropic-managed route on Google Cloud, pointed it at the Google-managed host `aiplatform.googleapis.com`, and it does not work. The two Google Cloud routes use different request shapes, so check each item below.

**Check the end of the URL.** A path ending in `/invoke/v1/messages` belongs to Anthropic managed, whose host is `claude.googleapis.com`. A Google-managed path ends with the model ID followed by `:rawPredict`, as in `models/claude-opus-5-5:rawPredict` for Claude Opus 5.5.

**Check where the model is named.** The Anthropic-managed request has `model` in its JSON body. The Google-managed request names the model only in the URL, so remove that field.

**Check where the version is sent.** If your command includes `-H 'anthropic-version: 2026-10-21'`, it still follows the Anthropic-managed pattern. Move the version into the JSON as `"anthropic_version": "2026-10-21"`, noting the underscore in place of the hyphen.

**Compare with the reference shape.** A Google-managed call looks like this:

```bash
curl https://aiplatform.googleapis.com/v1/projects/$ANTHROPIC_VERTEX_PROJECT_ID/locations/global/publishers/anthropic/models/claude-opus-5-5:rawPredict \
    -H 'Content-Type: application/json' \
    -H "Authorization: Bearer $(gcloud auth application-default print-access-token)" \
    --max-time 600 \
    -d '{"anthropic_version": "2026-10-21", "max_tokens": 1024, "messages": [{"content": "Hello, world", "role": "user"}]}'
```

The `Authorization` header needs no change when you move between the routes, because both examples use the same gcloud token command.